A running Claude Enterprise MCP tunnel stack gets replaced when its Argo CD Application is reused for a deployment. When you create the Application for an install, two settings follow from the install's name, which comes from the step where the connect token is stored. That name becomes the Application's name, and the namespace carrying that name becomes the Application's destination.